**I've been building MCP servers for a while and I'm happy running pre-release libraries. Where does that kind of testing help the project?**

Put it toward release candidates. The Model Context Protocol (MCP) project invites contributors to test release candidates of the MCP SDKs, meaning the builds that precede a final SDK release, and to check them against the draft specification. The word "draft" matters here. In the `modelcontextprotocol/modelcontextprotocol` repository, `docs/specification/draft/` is where fixes to the specification go, while the dated folders hold released versions. Your reference for this testing is the draft, not a dated release. If a release candidate has a bug, open the issue in that SDK's own repository in the `modelcontextprotocol` GitHub organization. If the problem is unclear text in the specification, open it in the specification repository.